**Flagging an old article to Claude**

Half of the help articles that Kenji's support bot relies on have not been reviewed for a year. Removing them would leave gaps, yet customers deserve to hear that the advice might be old.

The `context` field of a Claude API document block suits this. It carries information about a document that Claude can use in its answer but that is not available for citation, so a staleness warning fits there. The Claude Cookbook citations notebook, written in Python for `claude-sonnet-5-5`, does it for PetWorld, a made-up company, on a loyalty program article:

```python
"context": "WARNING: This article has not been updated in 12 months. Content may be out of date. Be sure to inform the user this content may be incorrect after providing guidance.",
```

Kenji adds a similar line at the top level of each old article's document block, beside `title` and `"citations": {"enabled": True}`.